**Q: `workspaces.remove(federation_rule_id, workspace_id)` isn't accepted. I passed the IDs in URL order to take a workspace off a federation rule. What's wrong?**

A: The argument order differs from the URL order. In the Anthropic Python SDK, the beta method's signature is `client.beta.organization.federation.rules.workspaces.remove(workspace_id, *, federation_rule_id)`. The workspace ID comes first, and the `*` makes `federation_rule_id` keyword-only, meaning you must pass it by name:

```python
response = client.beta.organization.federation.rules.workspaces.remove(
    workspace_id,
    federation_rule_id=federation_rule_id,
)
```

Here `client` is your SDK client. The call sends DELETE /v1/organizations/federation_rules/{federation_rule_id}/workspaces/{workspace_id} and returns a `WorkspaceRemoveResponse`. The sibling methods `list` and `add` take `federation_rule_id` as their first argument, so `remove` is the one that differs.